**Fetching one setting in a Claude Code mod**

*I only need a single value. Can I ask `$.settings.read` for it, maybe with a dotted path to something nested under `permissions`?*

One key, yes; a dotted path, no. The `key` argument, available from Claude Code v2.1.304, must be the exact name of a top-level key. For a nested value, read the top-level key and look inside the result.

```javascript
const merged = await $.settings.read({ key: 'spinnerTipsEnabled' })
const mine = await $.settings.read({ key: 'spinnerTipsEnabled', source: 'user' })
```

The first call returns the value from the merged settings. The second looks only at the `user` source, `~/.claude/settings.json`. Each resolves to `undefined` when the key isn't set where it looked.